# Case study: two agents, one threading question

A team runs two agents on the Claude Messages API, both with async tools. A slow call gets a running result at first and a late result once it finishes. Both agents started out on message threads.

**The simulation agent.** Its calls take many minutes. Message threads are short-lived, so a call often outlasted its thread and the request with the late result came back with a 404 error. Since that would happen to most of this agent's late results, the team now sends its conversation without `thread`.

**The inventory agent.** Its calls finish quickly, and it stayed on threads. The team still wrapped each late-result send in a handler for the 404 code `thread_not_found`. A continue request (any request after the thread's opening create request) can return it even on a thread used moments earlier, and some threads take no late results at all, which only this error reveals.

The handler rebuilds the conversation from the team's stored copy and sends it, with the result, in a new create request. A create request accepts every result that a request without `thread` accepts. The new thread can expire as well, and on some threads each request with a later result hits the error again.

**Two planned changes** would make the error expected for the inventory agent's late results:

1. Adding a server tool to the thread's `tools`, for a late result after a response that ended the turn.
2. Starting a thread at a `compaction` block.

For a call that is still running at a `compaction` block, the team sends the conversation without `thread`.